**Q: Dolly, the Claude-based marking tool for UK teachers: how much time saved?**

Anthropic's Dolly case study gives two headline figures. Marking time for digital quizzes and assessments fell by 60-70%, and each teacher saved 8-10 hours per week across multiple classes. The 60-70% reduction is stated specifically for digital quizzes and assessments, while the 8-10 hours is a weekly, per-teacher total. Dolly is a small education company whose platform uses Claude in Amazon Bedrock to grade assignments, generate lesson content and create student progress reports for UK teachers.